Watching a demonstration, a manufacturing engineer asks why the quoting workflow digs through old job records before it builds anything in CAD. He assumed the 3D model would come first and set the numbers.

In the `rfq-to-quote` skill of the Claude for Manufacturing plugin, the order is deliberate. Step 6 pulls cost history, comparables, routings and operation actuals through `data-consolidate` and the ERP. Step 7, the design step, builds an internal estimating model in Autodesk Fusion. Step 6 runs first "on purpose," because where a current-revision routing or trustworthy actuals exist, the model is a cross-check, not the basis of the quote. The skill's quick-start list puts it this way:

```
→ Step 6 BEFORE step 7: a current-revision routing makes the design a cross-check, not the basis
```

Pulling the records first shows whether that situation applies before any modelling begins.